A Claude Code deep link, a `claude-cli://` URL that launches Claude Code in a new terminal window, can be tested without publishing it on a page. One way is to paste the link into the browser's address bar. The other is to open it from the shell. Both rely on the `claude-cli://` handler, which Claude Code registers after a prompt has been sent in an interactive session on that machine.